Forging a sandbox's identity would also mean forging its log stream and its proposals for network rules. In the openshell-policy reference for Claude Managed Agents, that power, along with the power to mint client certificates, rests in two keys that the OpenShell gateway holds and no sandbox receives. One of them has no use once `make pki` is done and should be moved off the host: the gateway CA key. The other is the JWT signing key, and both are written in `state/openshell/pki`.